When a company's AI policy changes, users of the AI Governance plugin in Anthropic's claude-for-legal repository are told to re-run setup or edit the profile entries that were drawn from that policy. Those entries cover the uses it prohibits, the safeguards it requires, what it says about disclosing AI use to customers, employees or affected parties, and which vendors or tools are approved or prohibited. In the `ai-governance-legal` practice profile template they appear under the heading "AI policy commitments".